**I added the redirect URIs for Claude Desktop's Microsoft 365 connector under Mobile and desktop, saved, and one jumped to iOS/macOS. Did I break it?**

Nothing is broken. Microsoft Entra may list `msauth.com.anthropic.claudefordesktop://auth` in a separate **iOS/macOS** section after saving, and both sections are public-client platforms.

To verify your Claude for Government app, open **Manage > Manifest**. These three URIs, with your client ID in the second, belong under `publicClient.redirectUris` and not `web.redirectUris`:

```text
http://localhost
ms-appx-web://Microsoft.AAD.BrokerPlugin/APPLICATION_CLIENT_ID
msauth.com.anthropic.claudefordesktop://auth
```

While you're there, look for `msauth.com.anthropic.claudefordesktop.helper://auth`. Claude Desktop doesn't use that entry, so delete it if it appears.